Updating skills mid-task is something Claude Fable 5 handles well. As it works, it can revise a skill (the reusable instructions an agent follows) according to what the current task teaches it. This ability is useful alongside a manual review, because skills written for prior models are often too prescriptive for Claude Fable 5 and can degrade the quality of its output.